**Q: I'm about to have our mobile and web clients parse the event stream from the `server.py` in the Claude Cookbook's "Hosting your agent" notebook. Anything to watch out for?**

Yes: that Python server streams raw Claude Agent SDK message types straight to the caller. A request to `POST /sessions/{id}/messages` returns `event: message` entries whose data is the SDK's own message structure, followed by `event: done`. That is fine for a cookbook example, but it ties your clients to the SDK's shapes. For a real API, define your own stable wire format, meaning a fixed response schema that you control, and have clients parse that. A Claude Agent SDK version bump then doesn't break them.